**The OAuth menu on the Connectors page**

The **OAuth** menu controls how users sign in to a remote managed MCP server in Claude Desktop. Administrators find it in the Enterprise Admin Console: go to claude.ai, open **Organization settings**, then open the **Connectors** page under **Desktop 3P**. Every remote entry under **Managed MCP servers** has its own **OAuth** menu. The in-app configuration window offers the same fields. In an MDM or bootstrap configuration, those fields are the `oauth` keys of a `managedMcpServers` entry.